Jetpost's shared AI memory is a single place for decisions, plans and research that any AI assistant can read. The plugin's listing in the Claude marketplace states the benefit this way: "you stop re-explaining your project in every new chat." Jetpost also offers knowledge base search, which lets a user find past notes, decisions and conversations across their workspace.